**Get Compliance Settings (Claude API, beta)**

`GET /v1/organizations/compliance_settings` is the endpoint titled Get Compliance Settings in the beta organization section of the Claude API reference. A call to it retrieves the Compliance Settings of your organization. The request uses the HTTP GET method on this path:

```
GET /v1/organizations/compliance_settings
```

Changing the settings is a separate operation, Update Compliance Settings, which sends a POST request to the same path.